# Why Planning Comes First in Enterprise Frontier Safeguards Setup

Several choices in the setup of Enterprise Frontier Safeguards (EFS), a beta program for companies that Anthropic approves, can't be undone by the company that makes them. On Claude Platform, these include linking an organization, selecting **Customer use** and accepting the terms. Each belongs to one of three decisions that a company should settle before it begins.

The first decision is whether to accept the terms. One set of terms governs both EFS and Enterprise Data Controls. Since the company can't take acceptance back on its own, it should first review what getting access changes for its linked organizations, and only then confirm the program requirements and accept.

The second concerns how each organization is used. There are two answers, internal use and customer use. The answer must reflect real use, judged by the definitions in the EFS setup guide.

Which organizations to link or create is the third. An organization has no access to EFS until the Verification Portal links it to the company. When the company picks a new organization, the portal usually creates it at the point where the terms are accepted.

With the decisions made, an administrator goes to the Verification Portal at portal.anthropic.com, finds **Enterprise Frontier Safeguards** under **Programs**, clicks whichever setup button appears, for example **Finish setup**, and works through the prompts.

The use question takes another route on Claude Platform on AWS and on Claude Models on Google Cloud (Anthropic managed). There the portal never asks how an organization is used. The company has to ask its account team, or contact support, to set the organization to internal use or customer use.